Two employees tell their office manager that web search is greyed out in Claude, and she asks each to quote the text on screen. On a Claude Enterprise plan, that wording shows where the restriction sits.

"This feature is disabled for your organization." means the feature is off at the organization level. An Owner or Primary Owner controls that toggle, and no custom role can grant access while it is off.

"Contact your admin to request access to this feature." means the member's custom roles don't grant the feature. If it is enabled for the organization, a grant from any one of the member's roles is enough to give access.

In both cases the feature appears greyed out or hidden, so the message is the clue. Custom roles affect only members whose role is set to "Custom."